**The structure of "AI Capabilities and Limitations" on Claude Academy**

Claude Academy offers a course titled "AI Capabilities and Limitations". It has 13 lessons, and a course quiz and a completion badge come after them. The lessons are grouped into six sections: an opening section, four core topic sections and a closing section.

The opening section, "Getting started", holds three lessons. In order, they are "Intro to AI Capabilities and Limitations", "What We Mean by AI" and "How AI Gets Its Character".

Four core topic sections make up the middle of the course, in this sequence:

1. Next Token Prediction
2. Knowledge
3. Working Memory
4. Steerability

All four have the same two-part shape. A lesson that carries the topic's name comes first, and a "Try It Out" lesson on the same topic follows it. The Knowledge section, for example, consists of "Knowledge" and then "Try It Out: Knowledge". Four topics with two lessons apiece give eight lessons.

The last section of lessons is named "Putting it all together and next steps". Its two lessons are "When Properties Collide" and "Next Steps".

These parts account for the full total: three opening lessons, eight core lessons and two closing lessons add up to 13. The course quiz and the completion badge are listed after the final lesson, "Next Steps".